**Promptfoo**

Promptfoo is an open source LLM evaluation toolkit. It makes building automated test suites easy, and those suites can compare different models, hyperparameter choices and prompts against one another. The July 2024 Claude Cookbook guide on Retrieval Augmented Generation (RAG), a technique that lets Claude answer from a knowledge base, uses Promptfoo to take its evaluation deeper. The guide's Promptfoo material starts in the `./evaluation` directory.